# M&A and Board & Secretary: two corporate-legal interview modules compared

The cold-start-interview skill of Anthropic's corporate-legal plugin, part of the claude-for-legal repository, builds a practice profile one module at a time. A module runs only if the user has marked it active. Two of them are compared here.

| | M&A (Part 2M) | Board & Secretary (Part 2B) |
|---|---|---|
| Time | About 4–6 minutes | About 3–4 minutes |
| Config heading | `## M&A` | `## Board & Secretary` |
| Sample documents requested | Standard diligence request list and one prior issues memo | 5–6 prior board or committee minutes |
| Restriction on samples | Memo from a closed deal, nothing live | Closed meetings only |
| Skill fed | /diligence-issue-extraction | board-minutes |

The M&A module moves through deal posture, diligence structure, issues memo format, sell-side specifics, and the closing checklist with deal team briefing. Its two seed documents let /diligence-issue-extraction follow the user's own section structure, severity scheme and finding template on later deals in place of a generic template.

The Board & Secretary module asks about the user's formal role, the board's size and composition, its committees, the tool used for board materials (Boardvantage, Diligent and BoardEffect are named), and the meeting schedule. It continues with minutes practice, the use of written consents and any limits on them, and the annual governance cycle, which can include director elections, auditor ratification, equity plan approvals, say-on-pay if the company is public, and board self-assessment.

Seed minutes are required for the board-minutes skill, and a user with both formats should include one full-board set and one committee set. They can be supplied later with this command, and board-minutes prompts for them if they are missing:

```
/corporate-legal:cold-start-interview --module board
```